**Q: Our firm runs on Orion. What does Orion say its tie-in with Claude for Financial Advisors does, and whose access rules apply?**

According to Orion's quote in Anthropic's announcement, Orion's plugin for Claude for Financial Advisors brings a firm's portfolio and CRM (client relationship management) data into three activities: meeting prep, follow-up drafts and pipeline review. Orion said that all of this happens within the firm's existing permissions and controls. In Orion's description, the technology handles more of the preparation in the background so that the advisor can stay focused on the client and the conversation, and advisors walk in prepared without spending hours pulling everything together.